**`tool_use` blocks in a `schema_enforcement_failed` response**

`tool_use` blocks can still be present when a Claude API response stops with `schema_enforcement_failed` (models later than Claude 5.5). Among strict tool calls, made to tools with `strict: true`, the one that misses its schema is left out together with everything after it, while earlier calls can stay. Streams add two complications. The mismatched call's block can remain open, and in Python and TypeScript a stream helper's final message can end with a `tool_use` block whose `input` is incomplete. None of these calls should be run.